**`"thread": {"type": "create"}`**

The `create` type of the `thread` field starts a message thread (beta) on the Claude Messages API. Build the first request exactly as you would without a thread, with the full `messages`, `system` and `tools`, then add:

```json
"thread": {"type": "create"}
```

The API stores the conversation, Claude's reply included, under the `id` of the response. The request needs the beta header `message-threads-2026-08-12`.